`skill_id` on a custom skill reference holds the identifier that the Skills API assigned, for example `"skill_abc123"`. Custom skills are the ones your organization created through that API, and Claude Managed Agents (beta) attaches them through the agent's `skills` array. The entry pairs the ID with `type: "custom"`. This differs from a pre-built Anthropic skill, whose `skill_id` is a name such as `"xlsx"`. In Python:

```python
skills=[{"type": "custom", "skill_id": "skill_abc123"}]
```